Developers at a licensing office keep adding new Linux environments to their Windows PCs. The endpoint manager maintains a script that copies the Claude Code configuration into each one, and it keeps missing the newest.

One key replaces the script. Claude Code inside Windows Subsystem for Linux (WSL) normally reads its managed settings, the administrator-deployed configuration for Claude for Government, from `/etc/claude-code/managed-settings.json` inside each distribution. To control them from Windows instead, he adds this entry alongside the other keys:

```json
"wslInheritsWindowsSettings": true
```

It must go in the machine-level Windows settings: either `C:\Program Files\ClaudeCode\managed-settings.json` or the `Settings` value under `HKLM\SOFTWARE\Policies\ClaudeCode`. Claude Code inside WSL then reads the Windows settings first and needs no file inside the distribution. Claude Code is in early access in Claude for Government, and this setup requires version 2.1.336 or later.